The restart is the final server setup step for workload authorization grants, the beta feature that gets an OAuth access token for each agent in self-hosted Claude Managed Agents. Restart your servers, then read the logs. Each server must log your `mcp.allowed_hostnames` list, the message `workload authorization grants are signed`, and the message `cma-server listening`.